**Older Claude Code clients and newer relevance fields**

A marketplace operator whose users run a mix of Claude Code versions may wonder whether a plugin-suggestion field that an older client doesn't recognize will break loading. It won't; the older client still loads the marketplace. An over-limit value in a field the client does recognize is a different case, since that makes the plugin's entire entry invalid. The compatibility comes from a load-time rule for `marketplace.json`: Claude Code ignores any field it doesn't know under `relevance` or `relevance.signals`.